Swapping the model in a Claude API request that never sets effort can change the effort level that applies. Moving among Claude Haiku 5.5, Claude Sonnet 5.6, and Claude Opus 5.6 keeps it at `medium`. Switching from any of them to Claude Fable 5.2 brings `high`, because Fable 5.2 is the only one of the four with that starting value. The attribute behind this is each model's default effort, the default of the parameter that steers adaptive thinking. A model listed with no such value lacks support for the parameter.